To try the agent against the `canopy` project without AgentCore or GitHub integration, a developer working with riv2025-long-horizon-coding-agent-demo (an archived Anthropic repository) first runs `pip install -r requirements.txt`. Either of two commands then launches it: `make launch-local PROJECT_NAME=canopy`, or the direct form `python claude_code.py --project canopy`. Run this way, the agent uses the Claude SDK directly, and the repository's ONBOARDING.md refers to this setup as local mode.